# Help desk questions: Claude Desktop updates and hosts under the HIPAA configuration

These answers apply to Claude Enterprise organizations with the HIPAA configuration whose members run Cowork in Claude Desktop on macOS or Windows.

**Why does a Cowork user see a dialog about Code?**
The **Update required** dialog appears when Claude Desktop is older than the minimum version. Its wording names Code, but it shows in Cowork as well.

**Why do some members get an Update now button while others are told to ask an administrator?**
The button is there when automatic updates are on. If an administrator turned them off with the `disableAutoUpdates` key, the dialog sends the member to the administrator, who deploys each new version with a device management tool.

**Can the button appear with automatic updates off?**
Yes, on macOS, and on Windows where Claude Desktop was installed from the `.msix` package. Once the newer version is on the device, the dialog shows **Update now** instead.

**Which hosts are involved in updates?**
Update checks use `api.anthropic.com`, and app updates come from `downloads.claude.ai`.

**How does Claude Desktop learn that the HIPAA configuration is on?**
That status comes from `api.anthropic.com`, the host that also serves Claude API requests.

**What else comes from `downloads.claude.ai`?**
It provides the Claude Code binary and the virtual machine image in which Cowork runs shell commands.

**What is `claude.ai` for?**
Claude Desktop uses it for sign-in, for the Claude Desktop interface, and for the organization's settings.